**Architecture decision record: storing files in a slide-asset service that uses Claude's code execution tool**

**Context.** The service uploads customer logos through the Files API, has Claude build charts, short clips and decks in the code execution sandbox on the Claude API, and downloads the results through the Files API. We had to decide how the asset store treats C2PA Content Credentials, the signed manifests embedded in the metadata of generated media.

**Decision 1: no signing code.** Supported image, video and audio output is signed when it is downloaded through the Files API. Requests and response handlers stay as they are.

**Decision 2: expect a credential by format.** Charts saved as PNG, SVG, WebP, JPEG, GIF, TIFF, HEIC or AVIF are signed. So are MP4 and MOV clips and MP3, WAV, FLAC and M4A audio. Decks, spreadsheets, PDFs and text files fall outside the supported formats, so the store marks their credential field "not applicable".

**Decision 3: hash after download.** The store computes size and checksum from the downloaded bytes. A value calculated inside the container would disagree for signed files, because the manifest contributes a few extra kilobytes. What the viewer sees is identical in both copies, so the difference is not corruption.

**Decision 4: leave customer logos alone.** Uploads are kept exactly as sent. A logo that already had Content Credentials retains them, and the store makes no assumption that uploading adds one.

**Consequences.** Deduplication compares downloaded files only with other downloaded files. The asset table needs separate handling for three groups: signed generated media, unsigned generated documents and untouched uploads.